# Troubleshooting: an action runs but no component appears in chat

**Applies to:** TypeScript code that follows the UI State and Components Specification for the email agent in anthropics/claude-agent-sdk-demos, a Claude Agent SDK demo. A component here is a React view of stored UI state, and an action is a handler that can update that state.

**Check whether the result asked for a component.** `components?: ComponentInstance[]` is an optional field of `ActionResult`, in the same way as `data`, `suggestedActions` and `refreshInbox`. A result containing only the required `success` and `message` is valid and names nothing to render. The example `add_expense` action shows its dashboard by returning this:

```typescript
return {
  success: true,
  message: `Added $${params.amount} expense in ${params.category}`,
  components: [{
    instanceId: `comp_${Date.now()}`,
    componentId: 'spending_chart',
    stateId
  }]
};
```

**Check whether the handler took its error path.** In `add_expense`, the catch block calls `context.log('Error adding expense', { error: String(error) })` and returns `success: false` with an error message and no `components`. Seeing that log line means the handler threw before reaching the successful return.

**Check the component file's exports.** There should be two: `config`, typed `ComponentTemplate`, and a React component called `Component`. Inside `config`, look for `id`, `name`, `description` and `stateId`. The `componentId` that the action returns is a template ID, so `'spending_chart'` corresponds to a config with `id: "spending_chart"`, and that config sets `stateId: "financial_dashboard"` to declare the state it uses.

**Check that the template was loaded.** `ComponentManager.loadAllComponents()` resolves to a `ComponentTemplate[]`, so look for the ID in that array. After editing a file, the callback passed to `watchComponents(onChange)`, the hot reload method, receives the template list and can be inspected in the same way.